A bookkeeping service wants its Python agent to attach receipt scans to a vendor portal that has no programmatic interface. The developer needs the exact setup that lets Claude hand over files from one folder.

The browser toolset, in beta in the Anthropic Python SDK, supports this through its `file_upload` member and a `BetaLocalFilePolicy`:

```python
from anthropic.tools.browser import BetaLocalFilePolicy

browser = MyBrowser(
    backend,
    configs={"file_upload": {"enabled": True}},
    confirm=make_confirm(),
    url_policy=url_policy,
    file_policy=BetaLocalFilePolicy(
        upload_roots=["/task/uploads"],
        download_dir="/task/downloads",
        expose_download_paths=False,
    ),
)
```

`MyBrowser` is the developer's driver class, which operates the browser and must implement `file_upload`. `url_policy` is their function that vets `navigate` URLs. `make_confirm()` returns their approval callable, which returns `True` to run a call or `False` to refuse it. That callable is required: enabling `file_upload` without `confirm` makes the constructor raise a configuration error. The receipts go in `/task/uploads`, which should hold only the task's files.